**Reading the final report of a measured Claude API latency search**

The report from a measured latency search on a Claude API workload presents two recommendations, and each part of it follows from how the search was run.

*Why two results?* One is the best setup that costs no more per task than today's. The other is the best setup within the cost limit per task. That limit exists because the plan includes paid levers (latency changes that cost extra), and it is a separate figure from the budget that paid for the measuring.

*What each result is made of.* A result names a configuration, which is one particular model, effort and thinking setting taken together, and may add a combination, a set of the other changes switched on at once and tested on the strongest configurations.

*The share listed beside each change.* Every kept change was removed once, and the difference shows how much that change contributed.

*Where the headline numbers come from.* Both results were run again in a fresh pass, and those re-run figures are the ones reported. Like every pass in the search, it ran its configurations interleaved over the same tasks with the baseline, the current setup, among them. Where the report says "full pass", it means the entire eval apart from any tasks set aside.

*Rows marked "not tried: above your cost limit".* When no limit was named and nobody chose speed at any price, paid levers were priced and described but not measured. Pairings that could stay within the limit are the exception and were measured.

The report informs the choice without making it: the user decides whether to adopt either result.